**Q: I thought fast mode wasn't a thing on Google Cloud. We're on the Anthropic managed offering, so are we out of luck?**

That changed on December 21, 2026, when Anthropic launched fast mode for Claude Opus 5.6 on Claude Models on Google Cloud (Anthropic managed). Fast mode gives faster output in exchange for premium pricing.

You turn it on by setting `speed` to `"fast"`. The relevant field looks like this:

```json
{
  "speed": "fast"
}
```

The launch named Claude Opus 5.6 specifically. Check the premium rates before enabling it widely. Since you are on a cloud platform, also confirm that you meet the Claude Opus 5.6 data retention requirement: 30 days, unless your organization is eligible to use the model with zero data retention (ZDR).